**Three failure cases and their fallbacks for Zoom integrations**

A call that fails with a 429, a 5xx status or a network error is worth trying again, so it is retried with exponential backoff and jitter. Dependence on the Zoom API is guarded by wrapping it in a circuit breaker. Webhooks that arrive late or never arrive are covered by a reconciliation poller. The Zoom plugin in the GitHub repository anthropics/knowledge-work-plugins groups these three responses as "Fallback mechanisms" in its reference on distributed meeting creation and event processing, writing the retriable class as `429/5xx/network`.